The Cirra AI Salesforce Admin plugin, listed in the Claude marketplace on claude.com, shows the following skills under "What's included": sf-apex, sf-audit, sf-cms, sf-data, sf-diagram and sf-experience-cloud. Each skill covers one area of Salesforce work. The listing also shows a hook, an action tied to an event, named PreToolUse, which it describes with the words "Runs before a tool call".